A project that still depends on a 0.x release of the Anthropic Python SDK and is moving to 1.x crosses a major version, and Anthropic provides a guide for exactly this upgrade. To find it, go to the SDK's GitHub repository, `anthropics/anthropic-sdk-python`, and open the file called `MIGRATION.md`. The direct link is `https://github.com/anthropics/anthropic-sdk-python/blob/main/MIGRATION.md`.